A primary care group is opening an office in Boston, and its practice manager, Idris, needs heart specialists to refer patients to. So far he has been asking colleagues for names and saving them in a note.

Claude's NPI Registry connector finds US healthcare providers by specialty and location in the CMS registry of National Provider Identifiers (NPIs). This kind of search helps to build networks, identify referral partners or analyze provider availability. Idris can ask Claude, "Find all cardiologists practicing in Boston, Massachusetts." The same pattern works at other geographic levels and for organizations as well as individuals. "Search for nurse practitioners in ZIP code 90210" narrows to a ZIP code, and "Find all general acute care hospitals in New York" returns facilities. Appearing in the registry is not proof of a license, so Idris confirms active licenses with the state licensing board.